The handover note at a sports-recap generator reads: "Buckets are saved. To add our first league, just re-export the admin token I used." The engineer taking over wonders whether that elevated sign-in is the right one for registering clients.

It isn't. Setting up Enterprise Frontier Safeguards (EFS; beta, or Preview in Google Cloud's terms) on Claude Models on Google Cloud (Google managed) uses `ant auth login --profile admin --admin` and the `ANTHROPIC_AUTH_TOKEN` variable for saving buckets and keys through the Admin API. Onboarding calls, such as creating an end customer's user profile, use a different credential. Before the first end customer, the engineer does three things:

1. Clears the token:

```bash
unset ANTHROPIC_AUTH_TOKEN
```

2. Leaves the `ant` CLI's admin profile.
3. Signs in with the CLI to the default workspace, or uses another credential for onboarding calls.